**Is there a client library for the MCP Registry API?**

*Building a sub-registry that pulls Model Context Protocol server metadata from the official registry. Is a client SDK on anyone's plate, or am I on my own?*

It is on the MCP Registry Working Group's plate. Client SDKs, either generated or maintained by hand, are in the group's scope, and their purpose is to make it easy for clients and sub-registries like yours to integrate with the registry API. The work was at an early stage in the charter as last updated on 2026-07-30. Client SDK generation and publication was listed as Ideating, with a Q3 2026 target and the champion marked TBD. Having at least one client SDK available for registry consumers is one of the group's success criteria.